Inside a data team's notebook extension, analysts type programming questions into a side panel. The developer wants every answer to come from a Python-focused assistant without analysts having to say so each time, and wonders where that identity goes in the request.

With the Claude API's Python SDK, the role is passed in the `system` parameter of `client.messages.create`, while the question stays in `messages`:

```python
import anthropic

client = anthropic.Anthropic()

message = client.messages.create(
    model="claude-opus-5-6",
    max_tokens=1024,
    system="You are a helpful coding assistant specializing in Python.",
    messages=[
        {"role": "user", "content": "How do I sort a list of dictionaries by key?"}
    ],
)

print(message.content)
```

The model ID `claude-opus-5-6` selects Claude Opus 5.6. A role set in the system prompt focuses that model's behavior and tone for the use case, and a single sentence like the one shown already makes a difference.